The plan-payroll skill in Anthropic's Small Business plugin builds on the business's ledger, which can be MYOB, NetSuite, QuickBooks, Xero or Zoho Books. Other connected tools add detail on top of that base: Gmail or M365 for mail, the payment services PayPal, Square and Stripe, and either Gusto or QuickBooks Payroll as the payroll system. The skill also has a fallback in CSV files and timesheet uploads.